Getting a sales intro into Gmail in minutes rather than hours was the result Anthropic's customer case study reported for outreach at the cybersecurity company Cyera. The speed came from a Claude skill modeled on the company's top performers, which produced intros meant to "memorialize the best work from the best BDRs." BDR stands for business development representative. These reps also used Claude to assemble targeted prospect lists ahead of upcoming events and when following up on webinars.